Marta maintains a forecast service that farm co-op staff reach through an AI application. They keep asking her how a city must be written, so she has been circulating a spreadsheet of accepted names.

Her service is a Model Context Protocol (MCP) server, and MCP covers this need with parameter completion. A resource template is a parameterized URI, such as `weather://forecast/{city}/{date}`. A server that declares the `completions` capability can suggest values for those parameters through the `completion/complete` method, which returns an array of suggested values.

Once Marta's server declares that capability and handles the method, someone who types "Par" for `city` might be offered "Paris" or "Park City". A travel server works the same way: "JF" typed for `origin` in `travel://flights/{origin}/{destination}` might bring up "JFK". Her users can find valid values without knowing the exact format in advance.